Each `partial_json` value in a streamed Claude tool call is a slice of the final `input`, not a parseable document. The Messages API may send an empty slice or cut one mid-word. A `claude-opus-5` call to `get_weather` produced six, joined here in Python:

```python
fragments = ["", "{\"location\":", " \"San", " Francisc", "o,", " CA\"}"]
print("".join(fragments))  # {"location": "San Francisco, CA"}
```

A client can accumulate the strings and parse them at `content_block_stop`. One exception is a strict tool call, whose input might arrive all at once at the end and whose block can stay open with no `content_block_stop`.